**Q: I turned on `strict: true` for my weather tool in the Claude API and the request went through fine. Where in the response do I find the arguments that were validated?**

Look in the response's content list. With strict tool use, the validated arguments sit in tool use blocks, at `response.content[x].input`, where `x` is the position of the block. A block for a tool named `get_weather` looks like this:

```json
{
  "type": "tool_use",
  "name": "get_weather",
  "input": {
    "location": "San Francisco, CA"
  }
}
```

The `type` identifies it as a tool call, `name` tells you which tool is being called, and `input` carries the arguments. That `input` object is guaranteed to follow the tool's `input_schema` when the stop reason is `tool_use`.